**Q: Where does `task_budget` go when I set up an agent in Claude Managed Agents? I want to limit what it spends.**

There's no place for it, because Claude Managed Agents doesn't support task budgets. The feature for capping spend in Managed Agents is session budgets, so configure one of those instead.

A task budget is a Messages API feature, currently in beta on select models. You set it in `output_config.task_budget`, send the `task-budgets-2026-03-13` beta header, and Claude gets an advisory token allowance for its agentic loop that the API doesn't enforce. The choice therefore follows the API that runs your agent: a task budget for a loop built on the Messages API, and a session budget for Managed Agents. Claude Code and Cowork don't offer task budgets either.